It is midweek, and the owner of a print shop wants to prepare the pay run for the period now under way. The list of pay runs comes back with months of history and nothing for this period.

The connector notes in Anthropic's small-business plugin explain why. A bare call to Gusto's `list_payrolls` covers pay periods ending in the past six months up to today, so a current period that has not ended yet is missing. To find the run to stage, the notes say to pass:

```
processing_statuses: unprocessed
```

Along with that filter, set `end_date` up to three months ahead. From the results, pick the item whose `check_date` is nearest. If that item shows `calculated_at: null`, its roster is not yet materialized, a case the notes handle under `update_payroll`.